**Retrying after a setup script fix in Claude Code**

You corrected whatever made the setup script fail in a Claude Code cloud environment, and now the script needs another run. The next step depends on what failed to start. For an ordinary cloud session, begin a new session, which makes the script run again. For a run of a cloud scheduled task (Claude Code's automation triggered by a schedule, an API call, or GitHub events), the control to use instead is the **Run now** button on that task's detail page.